A Java backend for a greenhouse-monitoring service sends Claude API requests for many nurseries, with nothing on a request to say which nursery it belongs to. Several of them will apply to Anthropic directly for zero data retention (ZDR), and the developer wonders whether one shared record for all applicants would do.

Each end customer, meaning each nursery, needs its own user profile with the access type set to `application`, which is the default. In Java and PHP the field is `accessType`. It is `AccessType` in C# and Go, `--access-type` in the CLI, and `access_type` otherwise. Creating the profile is half the work: the backend must then attribute each request for that nursery with the user profile's ID. The enrollment link that the nursery applies from is also created for this profile.